A legal operations manager is evaluating tools and wants a sample analysis of a copied product manual before entering any details about his department. The `infringement-triage` skill, in the ip-legal plugin of Anthropic's claude-for-legal repository, has a provisional mode for this. When the practice profile is unconfigured, he can say "provisional", and the skill tells Claude to run the triage normally on four generic defaults: middle risk appetite, lawyer role, US jurisdiction and no playbook. "No playbook" means Claude does the full analysis rather than matching the facts against a list of the practice's positions.

The result is labeled as generic. The reviewer note and every finding block carry the tag `[PROVISIONAL]`. A closing note says the run used default assumptions and recommends `/ip-legal:cold-start-interview` for output calibrated to the practice's own playbook, jurisdiction and risk appetite.